**Which key made a Claude Tag change**

To learn which Enterprise Admin API key made a change through the Claude Tag API, read the actor on the change's Activity Feed event. The key is identified there by its ID, which has the form of an `apikey_` ID. For events from this API, a beta limited to Claude Enterprise organizations, the actor holding that ID is an `api_actor`.